Diego, a freelance developer setting up a client's Anthropic organization, wants the smallest Terraform block that creates a workspace, plus a list of what he can add later.

The `anthropic_beta_workspace` resource in the Anthropic Terraform provider (public beta) requires only `name`. The optional arguments are `betas`, `data_residency`, `deletion_protection`, `display_color`, `external_key_id`, `inference_data_privacy`, `tags` and `user_profile_id`. `display_color` is the hex color code representing the workspace in the Anthropic Console. `tags` holds user-defined string key-value pairs, and their keys may not begin with `anthropic`.

Diego starts with a name, a color and two tags:

```terraform
resource "anthropic_beta_workspace" "example_beta_workspace" {
  name          = "Workspace Name"
  display_color = "#6C5BB9"
  tags = {
    env  = "prod"
    team = "platform"
  }
}
```